**Asking questions with the Fibery plugin**

The Fibery plugin for Claude lets users ask about their Fibery workspace the way they would ask a colleague. Its marketplace listing gives examples such as "What happened with the Acme deal this week?" and "Who's still waiting on interview feedback?" According to the listing, Claude answers by searching records, documents, comments and activity history, and it turns the answers worth keeping into live reports.